The per-page checks in the seo-ai-visibility audit checklist (Anthropic's Small Business plugin) cover structure, images, links and contact details. Each page needs exactly one H1, the top-level heading, matching what the page is about. H2 and H3 subheadings should nest sensibly and not be chosen for how they look. Image alt text should describe the image and not be a keyword list. What the checklist calls money pages should be reachable in two clicks from the homepage, and the business name, address and phone must be consistent on every page.